Rafael runs the technology for a debate league. In his Windows viewing app, he wants one large picture that switches to whoever has the floor, without anyone clicking.

An active speaker element in the Zoom Meeting SDK for Windows does this, since it auto-follows the current speaker. The video container creates it with the type `VideoRenderElement_ACTIVE`, and the result is cast to `IActiveVideoRenderElement*`. The Zoom plugin's Custom UI Video Rendering example, in Anthropic's knowledge-work-plugins repository, writes it as:

```cpp
IVideoRenderElement* pElement = nullptr;
err = pVideoContainer->CreateVideoElement(&pElement, VideoRenderElement_ACTIVE);

IActiveVideoRenderElement* pActive = dynamic_cast<IActiveVideoRenderElement*>(pElement);
RECT activeRect = { 0, 0, windowWidth, (int)(windowHeight * 0.7) };
pActive->SetPos(activeRect);
pActive->Show();
pActive->Start();  // Begin auto-tracking active speaker
```

`SetPos` places the element, `Show()` displays it, and `Start()` is the call that begins tracking the active speaker. The example runs this at `MEETING_STATUS_INMEETING`.